Hugging Face Skills is a plugin listed in the Claude plugin marketplace on claude.com. It provides core operations on the Hugging Face Hub through the `hf` CLI, the command-line interface it uses for Hub work. The operations named in its listing are skill installation, repo management, jobs, datasets, models, Spaces, and discovery. The listing presents the plugin as a set of AI/ML capabilities for working with the Hugging Face ecosystem.